**The JAR path in `claude_desktop_config.json`**

The JAR path given after `-jar` in a Claude for Desktop entry for a Java Model Context Protocol (MCP) server identifies the file to launch, and it must be an absolute path. On Windows, each backslash in that path is doubled inside the JSON. The Windows entry for the Spring AI weather server in `claude_desktop_config.json` looks like this:

```json
{
  "mcpServers": {
    "spring-ai-mcp-weather": {
      "command": "java",
      "args": [
        "-Dspring.ai.mcp.server.stdio=true",
        "-jar",
        "C:\\ABSOLUTE\\PATH\\TO\\PARENT\\FOLDER\\mcp-weather-stdio-server-0.0.1-SNAPSHOT.jar"
      ]
    }
  }
}
```